**Q: I've chatted with Claude for months. With "101" in the name, I assume Claude 101 is strictly for people who've never touched AI, so I should skip it, right?**

Not necessarily. Claude 101, the Claude Academy course about Anthropic's AI assistant Claude, is meant for learners at any starting point. It names three kinds of people it serves. The first have never tried AI, but perhaps saw something a friend made and want to know how it was done. The second are just getting started and want to know how AI can help with their work. The third have used Claude for a while and feel they're only scratching the surface.

If that last description sounds like you, months of use don't put you outside the audience for Claude 101.